**Q: I'm new to running Claude Managed Agents on our own servers. My agent is rejected with a `400` that ends in "web_search is turned off". What are my options?**

That ending means web tools are off on your self-hosted server. You have two fixes. If the agent needs the tool, turn on web tools on the server. If it can do without, put this in the agent's entry for that tool:

```json
"enabled": false
```

The wording is one example of such a phrase, so treat similar endings the same way.

A different message points to a different cause. When the `400` names a domain that isn't allowed, or a maximum content size, the agent exceeds the server's limits on what agents can read. Update the agent to stay inside those limits.